Policy-monitor, a skill of the ai-governance-legal plugin (anthropics/claude-for-legal), gives an illustrative example of an ADVISABLE update. A policy says "we use AI to improve our products and services," and an AI Impact Assessment (AIA) approved an AI feature for customer support drafts. The policy technically covers the feature but is vague, so the skill advises more specific language so that customers know what they are interacting with.